**Briefing: Access and Administrative Tools in the Files.com MCP Connector**

*What it is.* Files.com, which the Claude marketplace lists as "The Secure File Orchestration Platform", provides an MCP connector. Through this connector, a user's Files.com site is brought into Claude, together with named tools that Claude can use on it.

*What bounds Claude's access.* The account that is connected sets the boundary. Because the connector relies on the permissions and access controls already in place in Files.com, Claude is limited to those files and folders that the connected account has authorization to use.

*Tools for users, groups and permissions.* The connector's tool list reaches past files to the accounts and rights on a site. For users, it includes `Create_User`, `Find_User` and `Delete_User`. Groups have a matching trio in `Create_Group`, `Find_Group` and `Delete_Group`. Permissions are covered by `Create_Permission` and `Delete_Permission`. Together these make eight tools, and three of them begin with Delete.

*Tools for automations, remote servers and logs.* Five more listed tools begin with Find or List. `Find_Automation` and `List_Automation` concern automations, and `Find_Remote_Server` concerns remote servers. Two are named for logs: `List_Action_Log` refers to the action log, and `List_Api_Request_Log` refers to the API request log.